**Can I save the cache marker along with the chat history, and trim old messages while I'm at it?**

The commerce-prompt-caching skill in Anthropic's commerce-builder plugin lists both as things that break a cache hit. The rolling marker is the cache breakpoint that the commerce-agents reference code puts on the newest persisted message, and `build_request_messages` applies it to the outgoing request only. If it is persisted into the stored conversation, that conversation gains one marker per turn.

Editing or dropping an earlier message rewrites the messages span, the cached stretch of conversation that the next call would read back. It also invalidates signed thinking blocks on the models that sign them. The reference loops never edit or drop an earlier message.